Customers of a used-textbook exchange sometimes get a condition report with the second half missing. The backend closes its stream the moment it sees `workflow_run.status_ended` from a Claude Managed Agents (beta) session, where dynamic workflows let the agent hand many-piece work to a workflow run.

That event ends one run, and the session may have more to do. The server next gives the agent the run's ending notice, the agent takes a turn on it, and during that turn it can start another run. The backend should drop the ended run from its set of open runs, keep reading, and check the set again at the next `session.status_idle` with `stop_reason` `end_turn`.

One case has no follow-up turn. A run ended by the session being archived or terminated gets no notice and no turn, and `session.status_terminated` follows instead.